While testing a data pipeline, Farid notices that his worker presents the very same signed token twice when it restarts. He wants to know whether Anthropic allows a token to be exchanged more than once.

The answer lies in `check_jti`, an optional parameter of the Claude API's beta Create Federation Issuer endpoint (`POST /v1/organizations/federation_issuers`), which registers an OIDC issuer for workload identity federation. It sets whether the jwt-bearer exchange enforces JTI single-use, a form of replay protection, for tokens from that issuer. The default is true, so enforcement is on unless he sends `"check_jti": false`.

One limit matters here: the check covers only assertions, the JWTs presented for exchange, that carry a `jti` claim. Tokens with no `jti` are accepted without single-use enforcement, even when `check_jti` is true. Farid should look at whether his provider's tokens include that claim.